At a mid-sized school, the administrator Mei-Ling needs report cards as Word files, grade sheets as spreadsheets, a slide deck for parents' evening and a web version of the newsletter. Some templates do not exist yet, while other documents only need tags placed in them. She would like one approach for all of it.

Her school uses Carbone, a declarative templating language, and the Carbone Skill from the Claude plugin marketplace covers both kinds of work. According to its listing, once the skill is installed Claude can design Carbone templates from scratch or embed correct Carbone tags into generated documents. The listing says this applies across all supported output formats: DOCX, XLSX, PPTX, ODT, ODS, HTML, Markdown and PDF. For Mei-Ling that means DOCX report cards, XLSX grade sheets, a PPTX deck and an HTML newsletter.